For a quick aggregate check such as total raised or round count, the S&P Global tool `get_funding_summary_from_identifiers` may be used, with low-looking figures verified against detailed rounds. It is not used as the main source, because despite its speed it can produce errors or incomplete data for companies whose detailed rounds do exist. The primary role always goes to `get_rounds_of_funding_from_identifiers`. This ordering of the two tools is Rule 3 in funding-digest, the Weekly Deal Flow Digest skill of the S&P Global plugin in anthropics/financial-services.